**How many rows a Claude API cost report returns, and in what order**

One total for a whole date range comes back when a request sets no grouping and no time bucket. Adding `group_by[]` dimensions produces a row for every combination with usage or cost, and adding `time_bucket_width` splits those combinations by bucket. Sorting follows `order_by` and `order`, with one refinement: a breakdown by `cost_type` or `token_type` does not scatter its pieces, which stay adjacent and share one ranking. All of these rows arrive in the `data` array of Get Cost By Dimension (`GET /v1/organizations/analytics/cost`, in beta).